`retry-after` is the response header that sets the pause between attempts when the Anthropic Rust SDK (beta) retries a Claude API request. The SDK waits as long as the header says, and otherwise falls back on a short exponential backoff. A different header, `x-should-retry`, governs whether a retry happens. When a response carries it, with `true` or `false`, the SDK obeys that value instead of the status code.